"Scripts" are short programs that an agent writes in a Claude Managed Agents session with async tools, a beta feature on select models. They run on Anthropic's servers. In such a session the agent has no direct way to call its tools, so a script makes the call for it, whether the tool is built-in, MCP or custom. Calls to any of the three kinds can be in progress while the agent continues.